The Workspaces page of the Claude Console, at platform.claude.com/settings/workspaces, is where an Organization Admin on Claude Platform creates a workspace for a customer who holds their own bucket. Follow **Create workspace** and select **Enterprise Frontier Safeguards**, along with **Use this workspace exclusively for one of your customers**, their bucket for both storage settings, and any key. One consequence to know beforehand is that Access Transparency turns on for the workspace permanently.